When a telemetry destination's workspace list is maintained somewhere other than Terraform, the next apply reverts any outside additions or removals, after displaying them in the plan. A reverted change may switch a workspace's export on or off. The remedy is a lifecycle setting that tells Terraform to ignore the argument:

```terraform
lifecycle { ignore_changes = [workspaces] }
```

It belongs in the `anthropic_telemetry_destination` resource of the Anthropic Terraform provider, which defines an OpenTelemetry destination for an organization.